**Getting from no app to a working workflow**

To run Claude in GitHub through an app of your own, the app first has to exist, and it then needs a private key. That key is generated under "Private keys" and downloaded as a `.pem` file that must stay secure. Installation follows, using "Install App" on the settings page to pick the target repositories. After that the app's credentials go into repository secrets, and finally the workflow is changed to use the app. Those five stages form the manual custom GitHub App procedure in the Claude Code Action setup guide.